**Extra parameters in `inputResponses` (MCP SEP-2322)**

`inputResponses` is the object in which a Model Context Protocol client answers a server's `inputRequests`. SEP-2322 (Multi Round-Trip Requests, Final, created 2026-02-03) covers the case where it holds more than the server asked for. The server SHOULD treat additional parameters as optional. It therefore SHOULD ignore unexpected information in the object that it does not recognize or does not need. The SEP records the accepted design, while the current specification is authoritative.